The product-legal `cold-start-interview` skill (Anthropic's anthropics/claude-for-legal repository) treats a connector listed in `.mcp.json` as *available* and one that actually responds as *connected*. It tells Claude to report ✓ only after a successful test call, such as a simple MCP list or search, and never from configuration alone. An untestable connector gets ⚪ with a one-line how-to, and a missing one gets ✗. Findings are reported in this form:

```
- ✓ [Integration] — connected (tested)
- ⚪ [Integration] — configured but not verified. Open your MCP settings to confirm.
- ✗ [Integration] — not found. [Feature] will fall back to [manual alternative]. [How to connect.]
```